`costBasisSpecIdRule` is the TRES Finance GraphQL query for viewing spec-ID rules, which pin a disposal to specific acquisition lots. The tres-cost-basis skill for Claude Code can filter it by `outflowSubTransaction_In`. Each rule comes back with its `outflowSubTransaction`, `disposedLotSubTransaction`, `amountToDispose` and `priority`.

```graphql
query CostBasisSpecIdRules(
  $limit: Int,
  $offset: Int,
  $outflowSubTransaction_In: [String]
) {
  costBasisSpecIdRule(
    limit: $limit,
    offset: $offset,
    outflowSubTransaction_In: $outflowSubTransaction_In
  ) {
    totalCount
    results {
      id
      outflowSubTransaction {
        id
        amount
        timestamp
        asset { symbol }
        belongsTo { name }
      }
      disposedLotSubTransaction { id amount timestamp }
      amountToDispose
      priority
    }
  }
}
```